`requestParameters.encryptionContext.associatedData` holds `Y21lay12YWxpZGF0aW9u` in the expected access-denied errors that Anthropic's customer-managed encryption key (CMEK) checks add to CloudTrail on Claude Platform and Claude Enterprise. Matching this field alone isn't enough to filter those errors, because any caller can set the value. The filter must also match `userIdentity.accountId` to `915198916910` and `resources.ARN` to `arn:aws:kms:<REGION>:<AWS_ACCOUNT_ID>:key/<KEY_ID>`.